**What a fresh Promptfoo run replaces in the RAG cookbook**

Running the Promptfoo evaluation again in the Claude Cookbook's July 2024 Retrieval Augmented Generation (RAG) guide tests the models named in `promptfooconfig_end_to_end.yaml` and writes over the recorded results. Promptfoo is the open source LLM evaluation toolkit used there. The recording that gets replaced compared two providers, labeled "3.5 Sonnet: T-0.0" for Claude 3.5 Sonnet and "Haiku: T-0.0" for Claude 3 Haiku. The file that holds it, and that the re-run overwrites, is `data/end_to_end_results.json`.